**Entries in a toolset's `configs` list (Python)**

`configs` is a field on the `agent_toolset_20260401` entry in an agent's `tools`, in Claude Managed Agents (beta). Each item names one tool of the agent toolset, and setting `enabled` to `False` switches that tool off for the agent. A contract reviewer with no use for the web can drop `web_search` and `web_fetch` with this Python value, passed as `tools` to `client.beta.agents.create`:

```python
tools = [
    {
        "type": "agent_toolset_20260401",
        "configs": [
            {"name": "web_search", "enabled": False},
            {"name": "web_fetch", "enabled": False},
        ],
    },
]
```